A platform developer has built an approval step for his team's Claude Code setup. Before it says yes to a shell command, it edits the command, and he wants to know whether the edited version still runs inside the Bash sandbox.

As of Claude Code 2.1.326, it does, on one condition. When a permission hook or an SDK host rewrites a command while approving it, the rewritten command stays in the sandbox if the original was checked as sandboxed. An approver that wants the command to run outside can add this field:

```
dangerouslyDisableSandbox: true
```

He should also check any setup that runs `claude mcp serve`. Version 2.1.326 changed that command to ignore `sandbox.excludedCommands`, so the entries in that setting have no effect under `claude mcp serve`.